# Design note: where review happens in a Claude Code PR workflow

**Background.** At Anthropic, code output per engineer increased significantly, and reviews became the bottleneck. The team responded by building code review agents for itself first. This note places those agents alongside two other Claude Code tools that act on a change.

**Stage one: right after the edit.** `/simplify` is a skill bundled with the Claude Code CLI. An engineer adds it to the end of a prompt, as in "make this code change then run /simplify". Parallel agents then look at the changed code for reuse, quality, efficiency and compliance with `CLAUDE.md`, the team's shared instruction file. All four checks happen in a single pass.

**Stage two: the team's own automations.** Subagents are best thought of as automations for the most common PR workflows. Each one is a Markdown file in `.claude/agents/`:

```
.claude/agents/
  build-validator.md
  code-architect.md
  code-simplifier.md
  verify-app.md
```

A team can give every agent its own name, color, tool set, allowed and disallowed tools, permission mode and model. The `/agents` command is the starting point for creating them.

**Stage three: when the PR opens.** Claude can dispatch a team of review agents, each focused on a different concern: logic errors, security issues or performance regressions. Their findings are posted as inline comments.

**Division of labor.** The `/simplify` pass needs no authoring, because it ships with the CLI. The subagent files encode workflows particular to the repository. The code review agents run on the opened PR and cover a different list of concerns from the one that `/simplify` covers.